# Lecture notes: making parallel Claude agents show their evidence

Splitting work across many agents raises a question of trust: why should the orchestrator, the main agent that delegated the work, believe what comes back? Anthropic's Python SDK orchestration mode example for the Claude API answers in layers.

**Instructions.** Subagents don't share the main loop's system prompt. Theirs reads:

```python
subagent_system = (
    "You are one agent in a larger parallel fan-out, assigned a single subtask. "
    "Investigate it directly, using bash to check facts rather than guessing, and finish "
    "by calling report_findings exactly once. Return findings, not narration."
)
```

**Structure.** The `report_findings` tool requires a `summary` and a `findings` array whose items each carry `claim`, `evidence` and `severity`. When a subagent calls it, the loop completes the other tool calls in the same response, then returns `json.dumps(block.input, indent=2)` with no additional request. Until a report arrives, the tool results of each response travel back together in one user message.

**Visible failure.** The fan-out accepts up to `MAX_TOTAL_SUBTASKS` prompts and passes them through the result journal (a JSON cache keyed by prompt hash), at most `MAX_CONCURRENT` at a time, or sequentially in the PHP port. A broken subagent leaves an error string in its slot without ending the run.

**Adversarial checking.** When the first wave is done, a second wave goes through the same subagent path with the opposite goal: refute each result. A verifier re-derives the claims from the underlying material and does not take the result on trust. If it is uncertain, it defaults to refuted.

**Judgment.** The orchestrator receives the original result and its verdict as a pair and weighs them. The extra wave adds to a fan-out that already multiplies token usage, so the mode suits work that justifies the cost.